**A read-only helper for repository analysis**

Counts, citations and words drawn from fixed lists are the only things returned when the Champion Kit plugin's `maturity`, `patterns`, `hackathon`, `climb` and `faq` commands delegate their reading in Claude Code. The agent doing that reading lacks both a shell and file-editing tools, so reading files is all it can do. It looks at the repo and at files the user has approved, for instance shared transcripts or an export of git history. That agent is `repo-scout`.